A new hire at a parking-payments company is writing an onboarding script that tells Claude Platform where to send trace data for each environment. He copied an older teammate's request template, which carries a dated header, and wonders whether his script has to send it too.

It doesn't. The script uses the telemetry destinations API, part of OpenTelemetry export, which sends telemetry to a destination that you register. OpenTelemetry export came out of beta on December 16, 2026, and from that date the telemetry destinations API no longer required the `telemetry-destinations-2026-08-11` beta header.

New code can call the API without that header. For the teammate's older scripts, which were written during the beta, Anthropic's "Migrate from the beta" guide for OpenTelemetry export is the place to check before editing them.